**Modelling the reply for a unit test**

Kwame maintains a small command-line tool that his operations team uses to confirm that traces can reach their backend. He needs a fixture for his unit tests and does not want to guess the shape of the reply.

His tool calls the Claude API's telemetry destination test endpoint, `POST /v1/organizations/telemetry_destinations/{destination_id}/test`. It returns a `TelemetryDestinationTestResponse` object, which is the result of one test span sent to a destination. The object has two fields: `type`, with the value `"telemetry_destination_test"`, and `result`, which says how the test went. A successful test looks like this:

```json
{
  "result": {
    "type": "success"
  },
  "type": "telemetry_destination_test"
}
```

Two fields are named `type`. The outer one labels the object, and the inner one, `result.type`, carries the outcome. Kwame's assertions should read the inner one.